Some jobs in a platform architect's pipeline demand deep thought, while thousands of others must finish quickly. She asks whether a single model has to serve both. Factory, which builds autonomous software engineering systems called Droids, split this work between two models, according to Anthropic's Factory case study. It used Claude 3 Opus for tasks requiring heavy reasoning and complex decision-making. For high-volume tasks that still required good reasoning but needed to be very fast, it used Claude 3 Haiku. The case study says this combination allowed Factory to create AI systems that could handle the ambiguity and complexity inherent in large-scale software development.